Next quarter's task list for Rosa, a platform engineer at a game studio, reads: set up a new database cluster for a launch, keep the existing one in order, move it to a newer version, and report on its condition. All of it is CockroachDB, and she wonders whether Claude Code has structured help for such routine work.

The CockroachDB plugin for Claude Code groups this work in its operations and lifecycle domain. The marketplace listing says those skills cover cluster provisioning, maintenance, upgrades and health reviews, which correspond to Rosa's four items in order. They are among the 22+ structured skills the plugin ships with, across 9 operational domains. For the health item she can also turn to the plugin's DBA (database administrator) agent with the listed prompt "Check my cluster health and recommend improvements".